**Which Guide to Open When a Zoom Windows Meeting SDK Project Fails**

The `zoom-meeting-sdk-windows` skill in the partner-built Zoom plugin (anthropics/knowledge-work-plugins) keeps its documents in four folders under `meeting-sdk/windows/`. Core architectural patterns are in `concepts/`, complete working code is in `examples/`, problem-solving guides are in `troubleshooting/`, and reference documentation is in `references/`. When a C++ project built on the Zoom Windows Meeting SDK misbehaves, the symptom decides which file to open.

**If callbacks never arrive,** open `troubleshooting/windows-message-loop.md`. The skill states that without a Windows message loop the SDK's callbacks do not fire. It flags the point as critical and reports that no other issue was as hard to diagnose.

**If the build fails on SDK headers,** open `troubleshooting/build-errors.md`. That guide explains the dependency issues between SDK headers and the required include order, and it has material on MSBuild as well.

**If the compiler reports abstract class errors,** the skill attributes them to missing virtual method implementations. The fix is found in the references folder: `references/interface-methods.md` lists every virtual method that the SDK requires and explains how to avoid these errors. The counts are as follows.

| Interface group | Required virtual methods |
|---|---|
| Auth | 6 |
| Meeting | 9 |
| Custom UI | 13 |

**If none of these fits,** open `troubleshooting/common-issues.md`, which provides a quick diagnostic workflow and error code tables.